Years ago, someone at a parts distributor added randomness settings to a shared request helper so that invoice extraction would come out consistently. Nobody remembered them until the extraction job was pointed at Claude Sonnet 5 and the Claude API answered with 400 errors.

Those settings are the sampling parameters `temperature`, `top_p` and `top_k`. Claude Sonnet 5 (`claude-sonnet-5`), launched June 30, 2026, returned a 400 error when any of them was set to a non-default value. The remedy is to stop the helper from sending custom values for all three on Claude Sonnet 5 calls.

This was one of three behavior changes that applied when migrating to Claude Sonnet 5. The others were that adaptive thinking was on by default and that manual extended thinking, `thinking: {type: "enabled", budget_tokens: N}`, was removed and also returned a 400 error.